SCIM provisioning is the auto-provisioning option that brings Google Workspace users into a Claude organization. Its availability is narrower than single sign-on (SSO): only Enterprise plans and eligible Console organizations can use it. When a Team plan sets up Google Workspace SSO for Claude, the admin skips the SCIM step entirely. JIT (just-in-time) provisioning is what a Team plan can use instead.